**Q: Setting up computer use for the Claude Code CLI on macOS 27.3, I clicked Choose Apps because it seemed like the tidier option. Now Claude's clicks and typing are flaky. What happened?**

**Choose Apps** is the cause: Claude can't click or type reliably with that choice. On macOS 27.3 or later, the Accessibility permission that computer use needs is granted this way:

1. Open **System Settings > Privacy & Security > System & App Protection Override**.
2. Click **+** and add your terminal app.
3. Click **Override System Protections**.

Since you already clicked **Choose Apps**, remove your terminal app from that list first, then add it again with **+**. Note what you're granting: **Override System Protections** lets your terminal app control your whole Mac. Computer use also needs Screen Recording so Claude can see the screen.